BEES, short for Benevolence Enhancing Expert System, is a platform built by the team of Soomin Syd Kim, project director at the nonprofit Brian Impact Foundation. It uses Claude to turn massive amounts of data into an easy-to-read summary about potential fellows. According to Anthropic's case study, the team turned to generative AI for two reasons: to expand the fellowship applicant pool and to assess each candidate more thoroughly.